**Triage guide: acting on the flags from an LLM case auditor**

For eval case sets beyond a few hundred items, one isolated model call per case can audit the cases themselves. The cost is roughly one cheap-model call per case, so the eval's owner agrees to the run first. The audit prompt begins "You are auditing a single case from an evaluation suite", passes in the case's prompt, its reference answer and a description of how the grader decides pass/fail, and tells the model to be conservative and flag only when reasonably confident.

Seven issues get a yes/no answer, and only a yes needs a one-line reason:

- `ambiguous`: two careful experts could reasonably disagree on the answer.
- `gold_suspect`: the reference looks wrong, incomplete or arguable.
- `answerable_from_memory`: a well-read model could skip the intended work.
- `grader_too_strict`: clearly correct answers would be rejected.
- `grader_too_lenient`: clearly wrong answers would be accepted.
- `trivially_cheatable`: a shortcut satisfies the grader.
- `other`: anything else that makes the result misleading.

Each verdict has this JSON shape:

```
{"case_id": "...", "flags": {"ambiguous": {"flagged": bool, "reason": "..."}, ...}, "overall": "ok" | "review" | "broken"}
```

Triage starts by clustering the verdicts by flag type. The clusters show the eval's top issues, and each issue is reported with example case IDs.

Doubts about references call for two separate hand checks. To test whether a case can be passed, run its reference through the grader and confirm a pass. To test whether labels are correct, which is the concern behind `gold_suspect`, take ten cases and re-derive the expected answers independently. A reference can pass the grader and still be wrong.